An aerial photography studio decides each evening where to send its drone crew. A template fills in two candidate cities and produces the message "What's the weather in Paris? Also check London." Claude often looks up one city, waits for the result, then looks up the other.

The Claude API supports parallel tool use, where one response holds several tool calls, and the wording of a user message can encourage it. Phrasing the tasks as happening together works better than adding the second as an afterthought. The template should produce this instead:

```text
Check the weather in Paris and London simultaneously.
```

Targeted prompting of this kind raises the likelihood of parallel calls on all Claude models, and Claude 4 and later models already make them by default when a request benefits from multiple tools. When both calls arrive, the studio's code returns both `tool_result` blocks together in a single user message.